**NetSuite in tax-season-organizer**

The tax-season-organizer skill of Anthropic's Small Business plugin supports NetSuite in both of its modes. For the quarterly path it pulls the profit and loss statement via `ns_runReport`. For the year-end path it pulls vendor bill payments by payee via `ns_runCustomSuiteQL`. The fields captured are the same as on the skill's QuickBooks path. NetSuite vendor records carry a tax-ID field, which stands in for the W-9 signal, meaning the indication that a W-9 is on file for that vendor.